**Q: Which commands build valuation models in Claude for Financial Services?**

Four modeling skills live in financial-analysis, the core plugin of Anthropic's Claude for Financial Services repository, and each has a slash command that you type to trigger it:

- `/comps` runs comps-analysis, a comparable company analysis with trading multiples.
- `/dcf` runs dcf-model, a DCF valuation with WACC and sensitivity analysis.
- `/lbo` runs lbo-model, a leveraged buyout model.
- `/3-statement-model` runs the skill of the same name, 3-statement-model, which populates 3-statement financial model templates.

The output is draft analyst work for a qualified professional to review. The repository states that nothing in it constitutes investment, legal, tax, or accounting advice.